**Worked example: looking up and removing a Workspace Member with the Claude API**

Suppose a developer wants to remove one User from a Workspace through the Claude API and chooses to look at the member first. The developer holds two values, the ID of the Workspace and the ID of the User, which fill the `{workspace_id}` and `{user_id}` placeholders in the paths.

**Step 1: retrieve the member.** Get Workspace Member fetches a single member with a GET request:

```
GET /v1/organizations/workspaces/{workspace_id}/members/{user_id}
```

**Step 2: delete the member.** The path stays the same and the method changes. Delete Workspace Member is called with DELETE:

```
DELETE /v1/organizations/workspaces/{workspace_id}/members/{user_id}
```

**Step 3: read the removal object.** The object documented with the Delete operation is `MemberRemoveResponse`, and it has three fields. With placeholders in place of real IDs, it has this shape:

```json
{
  "type": "workspace_member_deleted",
  "user_id": "{user_id}",
  "workspace_id": "{workspace_id}"
}
```

The `type` field gives the deleted object type. For Workspace Members its value is always `"workspace_member_deleted"`, and that same value is the field's default. The other two fields are strings: `user_id` holds the ID of the User, and `workspace_id` holds the ID of the Workspace. Their names match the two placeholders in the request path, so the developer can compare the object's IDs with the ones used in steps 1 and 2.